Devin, a freelance consultant, has written templates in Mustache and Handlebars for years, and a new client uses a different templating language. His worry is that an AI assistant will hand him tags that look plausible but belong to one of the languages he already knows, or to none at all.

The client's language is Carbone, and the official Carbone Skill in the Claude plugin marketplace addresses this concern. According to its listing, the skill ensures that Claude never invents Carbone syntax or confuses it with other templating languages like Mustache or Handlebars. That assurance is the listing's own claim. The skill is a reference for Carbone's syntax, including data tags written as `{d.path}` and complement tags written as `{c.path}`. Devin installs the Carbone Skill before asking Claude to write or edit the client's templates.